What Enterprise Frontier Safeguards (EFS) leaves out is data that Claude Platform features store for their own use. EFS is Anthropic's beta Zero Data Retention offering, and it covers Messages API requests in a configured workspace. Examples of uncovered data include:

- code execution containers
- Files API uploads
- Batch API results
- Claude Managed Agents sessions

The exclusion holds even when the feature is used within a Messages API request.